Marcus wrote a slash command for his accounting team's Claude Code plugin, and he wants teammates who open /help to see a line telling them what it does.

The setting for this is the `description` field in the command's frontmatter, the YAML block at the top of the Markdown file. The example-plugin in anthropics/claude-plugins-official defines it as the "Short description shown in /help". Its own legacy example command fills it in like this:

```yaml
---
description: An example slash command that demonstrates command frontmatter options (legacy format)
---
```

Marcus replaces that text with one short sentence about his command. The same field appears in the plugin's README for user-invoked skills in the `skills/<name>/SKILL.md` format, where it is also the short description for /help.